# Code review: a script that checks Plugin versions in child organizations

A teammate at a Claude Enterprise organization, the only kind that the Plugins API serves (Claude Console organizations and those with HIPAA readiness enabled are excluded), submitted this call to the Claude API's Get Plugin Version endpoint. It runs in a loop over child organizations:

```bash
curl "https://api.anthropic.com/v1/organizations/plugins/$PLUGIN_ID/versions/latest?organization_id=$CHILD_NAME" \
    -H "Authorization: Bearer $ANTHROPIC_API_KEY"
```

**Missing header.** The call sends neither `anthropic-beta: ce-plugins-2026-09-01` nor `anthropic-version`. Skipping the beta header is allowed, but a request that skips it must include `anthropic-version`.

**Wrong value type.** `$CHILD_NAME` holds a name. The `organization_id` parameter takes a UUID or an `org_`-prefixed ID, and anything else returns a 400.

**Key requirements.** Reading a child instead of the key's own organization needs a `read:org_audit` or `read:compliance_org_data` key created for all of the parent's linked organizations. The loop should also expect a 404 for an organization that is not a child of the key's parent or that lacks the Plugins API.

**Pacing.** The limit is 300 requests per minute for the organization the key was created in, or for the parent organization when the key has none of its own. All Plugins API `GET` and validation requests draw on that one allowance, so the loop needs a throttle.

Revised call:

```bash
curl "https://api.anthropic.com/v1/organizations/plugins/$PLUGIN_ID/versions/latest?organization_id=$CHILD_ORG_ID" \
    -H 'anthropic-version: 2026-10-21' \
    -H "Authorization: Bearer $ANTHROPIC_API_KEY"
```

For the key's own organization, the basic form drops the query string and uses the path `/v1/organizations/plugins/$PLUGIN_ID/versions/$VERSION` with the same two headers.